**When do my in-app tools start connecting?**

Anders maintains an internal help-desk agent and is tracing its startup sequence. The agent's tools are written inside his own application, and he can't tell at what moment they begin hooking up. He has been guessing that nothing happens until the first prompt arrives.

His tools run as an SDK MCP server, the kind of Model Context Protocol (MCP) server in the Claude Agent SDK that is defined in application code, with no separate process. The timing rule covers the case where such a server is registered by an `initialize` control request: it begins connecting as soon as Claude Code processes that request.

The trigger for Anders's timeline is therefore Claude Code's handling of `initialize`. Beginning to connect is different from having finished, and the `system` init message reports each server's status as of the moment Claude Code sends it.